**Manual setup in Microsoft Entra ID for Claude's Microsoft 365 connector**

Manual setup in Microsoft Entra ID adds the connector apps and grants admin consent directly in Entra rather than through Claude. It creates two service principals in the tenant: M365 MCP Client for Claude and M365 MCP Server for Claude. A service principal is a service-level identity for an app registration, and these two let the apps access and interact with the organization's data and resources via the Microsoft Graph API. Use it if the Entra Global Administrator has no Claude account or when troubleshooting the app install and permissions.